Fatima signed in to her `tracker` server yesterday, but Claude Code asks her to sign in again in a different project. Months ago she added `tracker` for herself with a staging address, and a teammate later committed a `tracker` entry with the production address.

She has one MCP (Model Context Protocol) server name defined in two scopes, user and project, with different endpoints. Claude Code stores OAuth sign-ins per endpoint, so a project where a different definition loads needs its own sign-in. Claude Code warns about the conflict in `claude mcp list` output and in `/mcp`. The warning quotes each scope's endpoint as written, with `${VAR}` references unexpanded, so it never shows a resolved value such as an API key.

She keeps the endpoint she wants and removes the other with `claude mcp remove <name> --scope <scope>`:

```bash
claude mcp remove tracker --scope user
```